Missing audio callbacks inside a Docker container, even though the audio subscription succeeded, are a known issue for Zoom Meeting SDK bots in the Zoom plugin's Linux transcription bot guide. For headless or Docker audio access in general, the guide calls for setting up PulseAudio. Its specific fix for the absent callbacks is to write the setting `system.audio.type=default` under a `[General]` heading into `~/.config/zoomus.conf`, after creating the directory:

```bash
mkdir -p ~/.config
echo "[General]\nsystem.audio.type=default" > ~/.config/zoomus.conf
```